**`add_user_message` and `add_assistant_message` once tools are used**

`add_user_message` and `add_assistant_message` are Python helper functions in the Claude Academy course on Claude with Google Cloud's Vertex AI. They build message history by adding dictionaries with `"role"` and `"content"` keys. Versions that support only single text blocks must be updated when a conversation uses tools, so that they handle multi-block content, including tool use blocks (Claude's instructions to call a function). For an assistant turn, the updated helper has to preserve the full content, as this statement does:

```python
messages.append({
    "role": "assistant",
    "content": response.content
})
```